To measure a new matter against a legal team's own risk calibration, two three-level ratings are needed: severity and likelihood, each high, medium or low. They are read against the house bands in `~/.claude/plugins/config/claude-for-legal/litigation-legal/CLAUDE.md` and combined through a matrix, whose result can be high, medium, low or a fourth level, critical. Alongside the rating go an estimated damages range and harms that are not monetary, including injunctions, consent decrees, publicity and precedent. This is the risk triage step of `/matter-intake`, a skill in the anthropics/claude-for-legal litigation-legal plugin.